# Comparing the Four Skills Behind a Zoom Meeting Bot

The meeting-bots guide in the Zoom plugin for Claude, a partner-built plugin in anthropics/knowledge-work-plugins, names four skills for building a bot that joins Zoom meetings. They differ in what they cover and in whether the automatic join-and-record chain uses them.

| Skill | Covers | Role in the join-and-record chain |
|---|---|---|
| zoom-rest-api | Meeting lookup, OBF/ZAK join tokens, optional cloud-recording settings | Opens the chain by fetching metadata and minting the token |
| meeting-sdk/linux | Visible bot join flow, raw recording, raw media access | Joins, calls `StartRawRecording()`, subscribes audio/video delegates, then writes PCM/YUV or sends it downstream |
| zoom-webhooks | Download of Zoom-managed cloud recordings after the meeting | Optional last stage with zoom-rest-api: receives `recording.completed` and downloads the assets |
| zoom-rtms | Invisible media access | Not in the chain; an alternative to the visible bot |

Two contrasts stand out. The first is between meeting-sdk/linux and zoom-rtms, and it concerns presence. A Meeting SDK Linux bot is in the meeting as a visible participant, whereas zoom-rtms is the option to take when media must be accessed invisibly.

The second is between meeting-sdk/linux and zoom-webhooks, and it concerns the kind of output. Raw recording through the Meeting SDK on Linux fits when the bot should own its audio and video files or feed real-time AI processing. When the goal is MP4, M4A or transcript files hosted by Zoom and available after the meeting ends, the correct path combines cloud recording settings, webhooks and the recordings REST API.